# A crossword checker whose debug log shows only verdicts

A puzzle editor built a Rust checker that asks Claude whether a cryptic clue is fair. The request has thinking switched on, and his debug log prints `message.text()`. He sees the verdict but wants the thinking content recorded beside it.

With the Anthropic Rust SDK (beta), `text()` returns the text of a reply. Any other content is read from `message.content`, the list of content blocks that make up a Claude API reply. Each block is a variant of `ContentBlock`, so a `match` separates them:

```rust
let message = client.messages().create(params).await?;
for block in &message.content {
    match block {
        ContentBlock::Thinking(block) => println!("Thinking: {}", block.thinking),
        ContentBlock::Text(block) => println!("{}", block.text),
        _ => {}
    }
}
```

A thinking block holds its content in `block.thinking` and a text block in `block.text`. The final `_ => {}` arm skips the remaining kinds.